**`ANTHROPIC_AUTH_TOKEN` and 401 errors on Safety Cases API message reads**

On Claude Platform, `ANTHROPIC_AUTH_TOKEN` should be unset if it holds an old token when a message read (a request to read a flagged message) returns 401:

```bash
unset ANTHROPIC_AUTH_TOKEN
```

The 401 itself says that your credential is invalid, expired, or revoked, and the fix is to get a new one. The credential in question on Claude Platform is an access token for flagged messages.